Updating an older helpdesk Model Context Protocol (MCP) server, Farid finds a shortcut. After the first request, the code remembers which user goes with a conversation identifier in the headers and trusts later requests that carry it.

That identifier is the `Mcp-Session-Id` header, and what to do with it depends on which protocol revisions the server supports.

MCP protocol revision 2026-07-28 has no sessions. If Farid's server supports only this revision, it should ignore the `Mcp-Session-Id` header.

If the server also accepts older clients, it must never use a session ID as proof of who the caller is. The shortcut has to go in both cases. In MCP authorization, the server acts as an OAuth resource server and validates the access token that the authorization server issued for it.